An insurance-quote startup's verifier serializes Anthropic access events from a data class that prints every attribute. Events lacking a user profile come out with `"user_profile_id":null`, and their hashes never match.

Optional fields follow their own rule in the Access Transparency transparency log, a beta feature that eligible customers read through the Claude Compliance API. In a leaf (a version byte plus the event's canonical JSON), an optional field is never `null`. For `user_profile_id`, the optional field of version `0x02`:

| Served value | Handling |
| --- | --- |
| A string, including `""` | Enters the leaf as that string |
| Omitted or `null` | The leaf has no such key |
| Any other JSON value | Reject the served event |

The serializer should test the value's type. A truthiness check would wrongly discard the empty string. Required fields behave differently: when omitted, they do enter as `null`.